**Titles beta: how many headers, and which exact string?**

One header, `thinking-display-titles-2026-12-01`. Thinking titles, the short status lines that stream while Claude thinks, require no other beta. Send it with each request that asks for titles; without it, `"display": "titles"` returns a 400 error.

Beta headers are how the Claude API gives access to experimental features and new model capabilities before they become part of the standard API. The Python SDK takes the string in the `betas` list:

```python
client = anthropic.Anthropic()

with client.beta.messages.stream(
    model="claude-opus-5-6",
    max_tokens=16000,
    betas=["thinking-display-titles-2026-12-01"],
    thinking={"type": "adaptive", "display": "titles"},
    messages=[{"role": "user", "content": "Plan a zero-downtime cache upgrade."}],
) as stream:
    for event in stream:
        if event.type == "text":
            print(event.text, end="", flush=True)
```

HIPAA-enabled organizations get a 400 error if they send this header.